**I heard RailCore can alert me when my waitlisted ticket moves, so I don't have to keep checking. Is that right?**

That is right. With the RailCore connector for Claude, you can check the PNR of an Indian Railways booking once, or you can track it. A tracked PNR produces alerts when the waitlist moves or when the chart is prepared. RailCore offers a separate kind of monitoring for trains: you can watch a train to know when it reaches a station. Train watches and saved trips belong to the RailCore account that you sign in with.